A support team lead has the same escalation notice appearing on many Notion pages, and he wants a script that finds where the notice was first written and which pages only point to it.

Such shared content is a `synced_block`, and the Notion API reference in the notion-api skill of Anthropic's claude-tag-plugins repository gives its payload as `{synced_from: null | {block_id}, children?}`. The `synced_from` field tells the two roles apart. A value of `null` marks the original, and an object with `block_id` marks a reference to it.

```json
{"type": "synced_block", "synced_block": {"synced_from": null}}
```

```json
{"type": "synced_block", "synced_block": {"synced_from": {"block_id": "..."}}}
```

His script can treat blocks of the first kind as originals and group the second kind by `block_id`.